Harkema, Dowling, Thornblade and Chapman's 2009 paper in J Biomed Inform is the citation for ConText, an orthogonal-axes model, which the ShARe/SHARPn schema operationalized (Mowery et al., CLEF 2014; Elhadad et al., SemEval-2015 Task 14). Uzuner, South, Shen and DuVall's 2011 JAMIA paper is the citation for the i2b2 2010 assertion classes. Anthropic's clinical-note-extract skill, in the anthropics/healthcare repository, draws on both: its presence, temporality and experiencer axes are the ConText model in ShARe/SHARPn form, and they project deterministically to the i2b2 classes for benchmark compatibility.